The end of the newest user turn, after the last cache breakpoint (the marker for where the cached prefix ends), is the cheaper place for a changing status line under prompt caching. On Anthropic's 20-issue triage job, run on Claude Sonnet 5 with the 5-minute cache, a 25-token status line placed there cost $0.59 USD per run on average. The same line at the front of the system prompt cost $4.24 USD per run.